Turning on a vendor's existing MCP server calls for instructions rather than code. Five items go into them: the exact place in the vendor's admin console for generating credentials; the scope, kept read-only unless writing is genuinely needed; whether the customer's plan tier covers the MCP, and the next step if not; where the credentials are entered, plus a clear warning against pasting them into the chat; and a test call proving the link works, with real records displayed. Claude is directed to produce this system-specific output at Tier 1 by the Claude for Manufacturing custom-connector skill.